A sales rep works with CRM operations, pipeline reporting and proposal generation. Code review, deployment workflows and incident response belong to engineers, while report generation, data validation and audit preparation belong to finance staff. Limiting each person's active Agent Skills to what their own job uses day to day keeps the set focused, and an enterprise achieves this by grouping Skills into role-based bundles.